**LTI platform work done by Anthropic staff**

When Anthropic staff set up an LTI platform integration for an organization, or later change it, the action is recorded in the Compliance API activity feed. Setting one up produces an activity of type `lti_platform_created`, and changing one produces `lti_platform_updated`. This request returns both kinds of staff action:

```
GET /v1/compliance/activities?activity_types[]=lti_platform_created&activity_types[]=lti_platform_updated
```